**Why would two sessions with the same number of pauses pay different penalties when Claude's 5-minute cache expires?**

Because the penalty depends on the size of the prefix, meaning the cached context that has to be written again, at the moment the pause happens. An expiry on a small prefix costs little.

Anthropic's September 24, 2026 triage runs on Claude Sonnet 5.5 show this. With 5% of turns paused, the randomly drawn pauses landed on small prefixes. The 5-minute setting came out between 2% cheaper and 12% more expensive than the 1-hour setting across three runs, 5% more on average, which is within run-to-run variation. Re-billing each 5-minute session's own tokens at 1-hour cache prices left the 5-minute setting only about 1% higher.